**Keeping a feature running while a customer's billing is refused**

A customer's request fails to bill, and you'd rather absorb the cost than show them an error. Claude Platform OAuth linked billing (beta) allows this, unless Anthropic has limited your organization to billing customers. Drop the customer's access token, send the request again as your operator service account, and include the `user-profiles-billing-2026-10-01` beta header that `billing_policy` requires. The setting that moves the charge to you is:

```json
"billing_policy": { "bill_to": "self" }
```